**Importing a Cowork project with a duplicate name**

*I'm importing a project into Cowork and already have one with the same name. Will merging overwrite my description?*

It won't. When a project you import shares its name with one of your Cowork projects, you can choose **Merge into existing**. The imported project's sessions then move into your project. If the import came with a description, that text is placed below yours, so your own wording stays.

Ready-made projects are the exception. These are projects that an organization deploying Claude Desktop with its own model provider adds to your list, and a ready-made project keeps its own description.